A C# developer at a hotel group maintains an agent on Claude Sonnet 4.6 that updates room status in a desktop housekeeping program. A refactor moved the calls to the SDK's standard client, and the beta header now goes out only with the opening request.

Claude Sonnet 4.6 supports computer use (screenshot, mouse and keyboard control) only through `computer_20251124`. That is one of two earlier tool versions, both in beta, and each needs its header on every request:

| Tool version | Beta header |
| --- | --- |
| `computer_20251124` | `computer-use-2025-11-24` |
| `computer_20250124` | `computer-use-2025-01-24` |

The fix is to call the beta namespace and set `Betas` to include `computer-use-2025-11-24` on each turn of the loop. Go also spells it `Betas`, Java uses `.addBeta()`, Rust uses `.add_beta()`, and the other SDKs take `betas`.